**How to configure domain filters for web search and web fetch in Claude Managed Agents**

Domain filters decide which hosts an agent's web tools may reach. They go on each tool's entry in the `configs` array of `agent_toolset_20260401`.

1. Add one entry per web tool and set `enabled: true`.
2. Pick one kind of list per entry. `allowed_domains` names the only hosts the tool can reach, and `blocked_domains` names hosts it cannot reach. One entry cannot hold both. Lists belong to a single tool, so search and fetch may use different kinds.
3. Add the setting that is specific to each tool, if you need it.

```json
{
  "type": "agent_toolset_20260401",
  "default_config": { "permission_policy": { "type": "auto" } },
  "configs": [
    {
      "type": "web_search",
      "name": "web_search",
      "enabled": true,
      "allowed_domains": ["docs.example.com", "arxiv.org"],
      "user_location": { "type": "approximate", "country": "US", "timezone": "America/Los_Angeles" }
    },
    {
      "type": "web_fetch",
      "name": "web_fetch",
      "enabled": true,
      "blocked_domains": ["ads.example.com"],
      "max_content_tokens": 50000
    }
  ]
}
```

Here search is confined to two domains, while fetch may go anywhere these filters do not block, which excludes only `ads.example.com`.

`user_location` belongs to `web_search`. Its `type` is `"approximate"`, and it takes the optional fields `city`, `region`, `country` and `timezone`, of which you must supply at least one. Write `country` as a two-letter uppercase ISO 3166-1 code and `timezone` as an IANA name.

`max_content_tokens` belongs to `web_fetch`. It is a positive integer that caps how much fetched text enters the agent's context, 50000 tokens in this example. Binary content such as a PDF is not subject to the cap.